An engineer at a warehouse company counts the parcels waiting on a loading dock and wants that number sent into Datadog from a small script. This is a custom metric, and the datadog-api skill's reference in Anthropic's claude-tag-plugins repository gives the endpoint for submitting one: `POST /api/v1/series`. The body has this shape:

```
{"series":[{"metric":"x","points":[[ts,val]],"type":"gauge","tags":[...]}]}
```

She replaces `x` with her metric name, fills `points` with a timestamp and value pair, and lists any tags in `tags`. The example uses the type `gauge`. For credentials, this endpoint needs only the `DD-API-KEY` header, unlike nearly all other endpoints in the reference, which also require `DD-APPLICATION-KEY`. Her script therefore carries no application key. Because the request has a body, it sends `Content-Type: application/json`.